**When Claude continues past the auto mode block limits**

Claude can carry on working even after the auto mode classifier in Claude Code has blocked 3 actions in a row or 20 overall. That occurs in a non-interactive run started with `-p` that lacks a permission host. From that point, the only way for a blocked action in the main conversation to run is approval from a `PermissionRequest` hook. There is a setting under which the turn finishes once 20 calls in succession have been blocked or refused: `permissions.denyInsteadOfPrompting`, when it is turned on.